An upgrade broke partway on the cluster behind a museum's collections assistant, and the developer's instinct is to uninstall everything and start over.

With a Claude Enterprise MCP tunnel on Helm, a failed upgrade calls for less. Leave the release installed and run the same `helm upgrade` command again.

Uninstalling belongs to one case only, a failed first install. In any case that is neither a failed first install nor a failed upgrade, the release also stays installed, and you apply the change. If the tunnel uses your own certificate authority (CA), add this flag after `-f values.yaml` to run setup:

```bash
--set setup.force=true
```

Keep the `mcp-tunnel` Secret throughout, since it can hold a CA already on the tunnel. Setup doesn't run at all with your own server certificate. Research preview tunnels follow these steps only on release 3.0.0 or later.